If a new connect token or setup token appears on a Claude Enterprise MCP tunnel, the Compliance API activity to catch is `tunnel_token_minted`, and revoking one produces `tunnel_token_revoked`. A certificate authority (CA) that joins the tunnel shows up as `tunnel_certificate_added`, while one that is revoked shows up as `tunnel_certificate_revoked`. Archiving the tunnel yields `tunnel_archived`. Set alerts on each of these, but don't depend on them alone: review the tunnel's CAs once setup is done and then at regular intervals.